The `oncall-handoff` skill's report template, in the claude-tag-oncall plugin of anthropics/claude-tag-plugins, asks for links on everything a reader might want to open: incidents, threads, monitors, changes and tickets. Three kinds of entry carry a specific requirement. Each incident block, each open item and each row of the alerts table links the Slack thread where it was handled. When an incident channel exists, meaning a short-lived Slack channel opened for that incident, the entry links it as well.